CLI sign-in, Workload Identity Federation and App Attest are three Claude API authentication methods for Claude Console organizations that produce the same kind of credential. Each supplies your code with a short-lived access token, valid for one workspace in the organization. With any of the three, you have no key to create, copy or rotate.